Picture an application built on Claude whose source material has outgrown one prompt, whose users want quicker answers, or whose spending adds up over a high number of queries. If those users ask targeted questions that each touch only part of a big document or collection, the effort of preprocessing the content into chunks becomes worthwhile. Such conditions point to Retrieval Augmented Generation (RAG), where only the relevant chunks go to Claude.